**Decision guide: does "Claude in Microsoft Foundry: Tool Integrations in Practice" match your question?**

This on-demand webinar on claude.com concerns Claude in Microsoft Foundry hosted on Azure. The cases below match common needs to what it covers.

**Your agent relies on one carefully written prompt.** The webinar addresses this situation directly. It holds that a single well-crafted prompt takes an agent only so far, and it shows how the available tool integrations extend an agent. Its workflows are built from scratch, with the most important setup choices covered along the way.

**You want to see several tools used together.** The session includes a build of one agent. Tool search lets that agent pick the right tool. The agent also searches the web, pulls in a document, reaches an external tool by way of the MCP connector, and hands back a result shaped with structured outputs.

**You want to know what data leaves Azure.** The MCP connector's scoping controls what data leaves your Azure environment, and the webinar explains how.

**You want a working setup on the first attempt.** The session goes through the setup checks that get all five tools running correctly the first time: tool search, the MCP connector, web search, web fetch and structured outputs.

**You wonder whether it is live.** One listing was a pre-recorded rebroadcast of the 3 September session. For that rebroadcast, members of the Anthropic team were announced as being in the chat live to answer questions.